Who decides whether Claude pauses to reason after a tool returns? Claude does. It judges whether a given result calls for further thought, so a developer watching a tool loop may see reasoning after one result and none after another. Claude often skips thinking when the next call is obvious. This discretion exists because interleaved thinking, the name for thinking between tool calls, belongs to adaptive thinking.